# Troubleshooting: A Managed Agents Poll Loop Hangs Despite a Timeout

**Applies to:** Claude Managed Agents (beta), Python clients that fetch session events by polling with raw `requests` or `httpx`.

**Symptom.** Your poll loop sets `timeout=(5, 60)` in `requests`, or `httpx.Timeout(120)`, yet one call runs far past that number of seconds and never returns or raises.

**Cause.** Neither setting limits how long the whole call may take. Both act as per-chunk read timeouts, and the timer starts over each time a byte arrives. A response that trickles in slowly keeps resetting the timer, so the call can block forever.

**First fix: use the SDK.** The Anthropic Python SDK is the preferred way to poll session events, ahead of hand-written HTTP calls. The `list` method returns an object whose `data` attribute holds the events, and each event has a `type` and an `id`:

```python
events = client.beta.sessions.events.list(
    session_id=session.id,
)
for event in events.data:
    print(f"{event.type}: {event.id}")
```

**Second fix: add a real deadline.** If you have to keep the hand-rolled loop, enforce elapsed time yourself. Two options work:

- Record `time.monotonic()` at the level of the loop, compare it against your deadline, and exit explicitly once the deadline has passed.
- Wrap the call in `asyncio.wait_for()`.

Raising the numbers in `timeout=(5, 60)` or `httpx.Timeout(120)` changes only the allowed gap between bytes, so it does not produce a wall-clock limit.